A pharmacy chain runs its patient-facing assistant in a Claude API organization with HIPAA readiness. The marketing team then adds a slogan generator under that same organization, and some of its requests come back with `400` errors even though they contain no health data.

The cause is the scope of enforcement. HIPAA readiness on the Claude API applies at the organization level, so workloads that have nothing to do with HIPAA might receive the same `400` error. One organization is not meant to serve both HIPAA and non-HIPAA workloads.

The remedy is a separate organization for work that does not require HIPAA readiness. The slogan generator moves there, while the patient-facing assistant stays in the HIPAA-enabled organization.